**Q: How do I check whether my agent's system prompt is any good?**

The system prompt design guide in the plugin-dev plugin (`system-prompt-design.md`) offers two tests.

The completeness test asks whether the agent can handle six situations based on the system prompt alone: typical task execution, the edge cases mentioned, error scenarios, unclear requirements, large or complex inputs, and empty or missing inputs.

For the clarity test, you read the prompt and ask four questions. Can another developer understand what this agent does? Are process steps clear and actionable? Is the output format unambiguous? Are quality standards measurable?